Navigating a codebase, executing searches and applying refactorings are tasks that developers in JetBrains IDEs can carry out with an agent, with no context switch. The agent sits inside JetBrains' AI Chat interface, and its access to IDE functionality comes by way of the JetBrains MCP server. JetBrains offers this agent under the name Claude Agent.